**The `.gitignore` files across the claude-for-legal plugins don't match. OK to unify them?**

Ask first. The CLAUDE.md in Anthropic's `claude-for-legal` repository acknowledges that the per-plugin `.gitignore` files differ slightly from one plugin to the next, and it puts them on its list of things to leave alone. Its verdict on the differences is "Probably intentional; ask before unifying." That wording is a hedge: the file doesn't state for certain that the variation is deliberate. It does make clear that a contributor shouldn't replace them all with one shared version without checking beforehand.